**Q: Some of our rules are fuzzy, along the lines of "looks under 25." How did the Claude Cookbook guide "Content policy enforcement with Claude" handle clauses that no existing field could answer?**

Where a clause needed judgment, Claude created a derived field: a new field whose `judge` instruction is a precise yes/no question. The sample compile of the synthetic ad policy produced six, including `responsible_drinking_message_present`, `depicted_person_apparent_under_25`, `guaranteed_winnings_or_risk_free_bet_claim` and `credit_terms_shown`. The guide illustrates the format this way:

```json
"depicted_person_apparent_under_25": {
  "type": ["boolean", "null"],
  "judge": "True if any person depicted appears to be under 25. Null if no people or indeterminate.",
  "source_policy": "1.1"
}
```

Rules reference a derived field like any other field. Its question is answered during the same single extraction call as the rest, so the rule engine itself never calls a model.